**Q: I check who is behind a plugin before I add it. The "Verified" label on Vocal Remover means Anthropic confirmed the developer's identity, correct?**

Correct. The Claude marketplace shows a developer tier for Vocal Remover, and that tier is "Verified." The marketplace explains the label this way: "Verified plugins come from developers whose identity Anthropic has verified." For Vocal Remover, the developer is MegaScenes, so the label says that Anthropic has verified the identity of MegaScenes. The plugin itself splits a song from a user's MegaScenes library into an instrumental file and a vocal file, or into six stems (separated parts of the recording).